**Our wiki is stale, but I reckon an old doc beats having nothing at all. Does the documentation skill in Anthropic's Engineering plugin see it that way?**

It takes the opposite position. "Keep it current" is the fourth of five principles in the `documentation` skill, part of the Engineering plugin in the anthropics/knowledge-work-plugins repository, and the reason given for it is "Outdated docs are worse than no docs". That is the skill's own claim, stated as its justification for the principle. It fits the skill's description, which defines the job as both writing and maintaining technical documentation.